**Where's the delete button for a design system I added?**

*Claude Desktop on 3P. I added my brand folder in Settings and now I want to swap it out. I don't see any buttons.*

The controls are in the **⋯** menu on the design system's row in **Settings > Design systems**. For a design system that you added from a folder, that menu has three items:

- **Update** lets you choose the folder again so that Claude Desktop picks up its files.
- **Set as your default** makes it the one Claude uses for designs and decks unless you ask for another.
- **Remove** takes it off the list.

Updating and removing apply to design systems you added yourself. The ones your organization provides can't be updated or removed by users.